**Does "All generally available" give a role computer use?**

Not by default. Computer use is a beta capability that lets Claude see the screen and use the apps a user allows, and it is rolling out to organizations gradually. On Claude Enterprise plans, a custom role whose Capability access is "All capabilities" includes computer use. A role set to "All generally available" doesn't include it, with one exception: such roles do get it if they are left selected when you turn computer use on. So if you want those roles to stay without computer use, check which ones are selected at the moment you enable it.